**Finding what a Claude model costs today**

To estimate spend on the Claude API, a developer needs the rate for the model in question, and the unit of that rate is the token. Current rates for all Claude models are published in one place, Anthropic's Pricing page (platform.claude.com/docs/en/about-claude/pricing). Per-token price is only an input to a model decision, though: when choosing or switching models, Anthropic recommends comparing on cost per completed task.